**Q: How much content can one writer handle with brand.ai?**

Anthropic's case study on brand.ai puts the figure at 600 pieces of content managed by a single copywriter. Brand.ai is a brand management platform powered by Claude, and the 600-piece number is one of the headline results that the case study reports for it. The case study gives no time period for that figure. A related result in the same case study concerns reach: the platform maintained brand consistency across thousands of global touchpoints, meaning the many places where a brand appears to its audience.